**Q: Nightly batch agent on the Claude API, zero humans watching. Any downside to banning text between tool calls?**

Possibly. Where nobody reads that commentary, an instruction not to write it is a reasonable latency candidate, because every output token left unwritten comes off the time to finish. Treat it as a test, though. Commentary can help keep the model on track on long tasks, so removing it can cost quality.

Run your eval (scored test tasks) with and without the instruction, include long tasks, and compare both seconds and quality. Read the migration notes for your target model first: on Claude models that write progress updates, those notes come back as thinking blocks.